**Q: The skill is called transcribe-video, so I take it VideoDB can't turn my audio-only voice notes into text?**

The name suggests that, but audio is covered too. The `transcribe-video` skill in the VideoDB plugin for Claude transcribes a video or audio file to text. Its description in the Claude marketplace lists the kinds of material it is meant for: a YouTube video, a podcast, an interview, a lecture, a meeting or call recording, a voice note, or the user's own file. Voice notes appear in that list by name, so your case is one that the skill is intended to handle.